An identity engineer at an insurance broker wants staff to sign in to the Claude app with their company accounts. Searching for "Oidc" among the settings, he finds similar-looking names and is unsure which belong together.

Claude Desktop on 3P (third-party) has two such pairs of managed-configuration keys for OIDC (OpenID Connect) sign-in. In each pair, one key is for the identity provider (IdP) and the other is for the sign-in flow.

The gateway pair is `inferenceGatewayOidc`, shown in the app as "Gateway SSO IdP (OIDC)", with `inferenceGatewayOidcAuthFlow`, shown as "Gateway sign-in flow". The identity provider pair is `inferenceIdpOidc`, shown as "Identity provider (OIDC)", with `inferenceIdpAuthFlow`, shown as "Identity provider sign-in flow". The second flow key has no "Oidc" in its name.

All four are Connection keys that also work with the Admin Console.